Jonas writes help articles for a travel-booking company. His internal notes sit in Notion, and another department keeps its material in Confluence. He wants to know which of the two a Claude support plugin comes ready for.

The Customer Support plugin in anthropics/knowledge-work-plugins groups such tools under its knowledge base category, shown in its files as `~~knowledge base`. Two servers are included there: Guru and Notion. Confluence and Help Scout appear as other options.

For Jonas, Notion is an included knowledge base server, while Confluence is listed as an alternative in this category. Either can fill the role, because the placeholder stands for whatever tool the user connects. The plugin's `.mcp.json` pre-configures specific MCP servers, and any MCP server in the knowledge base category works.